A bioinformatician at a core facility serves two kinds of colleagues. Some want a full readout of an analysis, others want a brief one, and most eventually ask for a file to keep with their project data. He is considering Enrichr MCP Server, the Claude marketplace plugin by Tianqi Tang that provides gene set enrichment analysis using the Enrichr API, and he needs to know how its results can be shaped and saved.

Two listed features answer this. The output format is configurable, with three choices: detailed, compact or minimal. Separately, the server can export results to TSV (tab-separated values) files. He can therefore pick one of the three formats to suit the colleague he is helping, and export a TSV file when someone asks for results in file form.